**Renaming an access group after a reorganization**

After a reorganization, Priya's "Platform Team" is now called "Infrastructure", but the group that holds their permissions in her company's Claude Enterprise organization still shows the old label. She wants to correct it from a script.

The Claude API has a beta organization endpoint for this job, Update RBAC Group. An RBAC (role-based access control) Group is identified by its ID, and the endpoint changes its name:

```
POST /v1/organizations/rbac_groups/{rbac_group_id}
```

Priya puts the group's ID in the path and sends `{"name": "Infrastructure"}` as the JSON body.

Two conditions decide whether this works for her. Her organization must be on Claude Enterprise, because the RBAC Groups API is available only there. The group also must not have been provisioned by an identity provider: groups with source type `"scim"` cannot be modified via the API.